**Executor and advisor pairing on Claude Fable 5.2 and Claude Mythos 5.2**

The advisor tool, in beta, pairs an executor (the request's own model) with an advisor that must be at least as capable. For a Claude Fable 5.2 or Claude Mythos 5.2 executor, the advisor's `model` field takes one of two values:

```text
claude-fable-5-2
claude-mythos-5-2
```

Leaving Claude Fable 5.1 or Claude Mythos 5.1 in that field produces a 400 error. Changing the field is an edit to `tools`, so apply it in new conversations.